From startup through tool execution to completion, a Claude Code session offers eight points where automation can run, as counted in Anthropic's hooks article dated December 11, 2025. They occur when a session begins or resumes (SessionStart), when a prompt is submitted (UserPromptSubmit), before a tool executes (PreToolUse), before a permission dialog (PermissionRequest), after a tool completes (PostToolUse), before context compaction (PreCompact), when a subagent completes (SubagentStop) and when Claude finishes responding (Stop). These eight are the hook events.